An office manager at a property management company scans incoming legal mail for the legal department and usually throws away the envelopes. Counsel asks her to start noting how each letter arrived, and she wants to know why.

The `/demand-received` skill in Anthropic's claude-for-legal litigation-legal plugin gives the reason: delivery method matters for deadline calculation. When it reads a demand letter, the skill tells Claude to record whether delivery was certified, by email or by courier, alongside the date received and the date signed.

In the same step, the letter is classified by demand type. The categories are payment, breach/cure, C&D (cease-and-desist), preservation, settlement, and other. A couriered letter from a contractor asking for money would be recorded with courier as the delivery method and payment as the type.